A function in a Python MCP server should declare the types of what it accepts and what it returns. In the signature below, `user_id` is marked as a string and the result as a dictionary with string keys and values of any type.

```python
from typing import Optional, List, Dict, Any

async def get_user(user_id: str) -> Dict[str, Any]:
```

These annotations are type hints, and the Python guide in Anthropic's mcp-builder skill asks for them throughout the code, drawing the names from the `typing` module.